A brand strategist at a consumer goods company does much of her drafting and analysis in Claude. She would like polling and market research to be reachable in the same place, and she wonders whether any research provider offers a way to do that.

Morning Consult has a listing in the Claude Marketplace as a plugin. Its one-line description reads "Global market intelligence: brands, economy & politics," which tells her the three broad subjects it covers. The listing invites teams to put Morning Consult intelligence to work in the AI tools they already use, which matches her wish to stay in one workspace.

To get it, she opens the Morning Consult page at claude.com/marketplace/plugins/morning-consult and selects "Add to Claude," a link that opens in a new tab.